**Comparison: the short Operations page and the full dashboard**

Two Operations pages are involved when the morning-plant-pulse skill of the Claude for Manufacturing plugin runs. The full page is the Operations Command Center dashboard. The short page is an addition to it.

| | Full page | Short page |
|---|---|---|
| How many | One per site | One HTML file per production day |
| How it is kept | Updated in place, with its trend panel | Written beside the figures as `operations-short-<site>-<day>.html` |
| Safety | Above the freshness line | Above the freshness line |
| A stop whose duration disagrees with its timestamps | Minutes held out | Minutes held out |

Both pages are meant to be kept. The short page's footer reads "The full Operations page is separate; keep both," and nothing on it tells anyone to save over the full page.

The shared rows come from the daily-production-report skill. Its step 7 safety rule outranks every other ordering rule. On the short page, Safety always appears and lists each machine to lock out, each diagnosis record that is safety-flagged or blocked for a missing flag, why a seized machine may be missing, and the standing lockout line. Step 4 of that skill is where the full page holds out a conflicting stop's minutes. The short page does the same, so its Month view always equals the full page, and it lists the conflict on the stop's row and under each table.

That Month view belongs to the short page's Day / Week / Month control, which changes only Output, Downtime, and Scrap, cost and quality. Month runs from the 1st through the selected day and is marked "Partial month" until the last day. Week runs Monday to Sunday around the selected day. A click on a day in any breakdown opens that day.